**Q: Windows user here. Anything in Claude Code 2.1.340 I should check before or after upgrading?**

Check your backslashes. On Windows, Claude Code 2.1.340 changed how Bash commands treat backslashes so that the handling matches Git Bash. The changelog advises going through skills and instructions and looking for commands that contain two backslashes in a row.

The release also improved resource use on Windows. Memory use improved by about a quarter for each session, and hooks start more quickly on Bedrock, Vertex and Foundry.